Anthropic's Founder's Playbook, a guide to building an AI-native startup, describes the Scale stage as the move from thousands of users to millions and from one market to many. At every prior stage, the guide says, founders could feel their way through growth by staying close to users and adjusting course based on data from tight feedback loops plus a healthy dose of founder instinct. At Scale, the goal becomes systematic growth sustained by mature organizational operations.